**Verifying a batch of attachments before using them**

Before a job references 60 stored files in Claude Messages requests, it can confirm in a single Files API call that they all resolve in its workspace. A successful response alone proves nothing, since unresolved IDs are dropped from `data` without any error; if 58 files return, the job must compare returned and requested IDs to learn which two are absent. The call is a list request that passes the IDs, 100 at most, as `ids[]` query parameters.